Finding nothing wrong in the messages of an Enterprise Frontier Safeguards (beta) Safety Case is reported with a short response file that confirms no categories, so `policy_categories` is empty or absent. The file still names the case in `case_id`, gives the numeric schema version `1`, and states the response time in ISO 8601 form with an offset. The finding itself is `no_violation` in the `determination` field:

```json
{
  "schema_version": 1,
  "case_id": "rvc_01Hq3Zt8KpWv5NcR2yLbXs7D",
  "submitted_at": "2026-11-25T16:02:10Z",
  "determination": "no_violation",
  "policy_categories": []
}
```